**How to load a self-hosted Claude Managed Agents backup on Kubernetes**

These steps apply to a Kubernetes deployment of self-hosted Claude Managed Agents. They put the backup in a separate PostgreSQL database, so a load that fails cannot damage the database in use. Stop your clients and any workers that you launched yourself before step 1.

1. **Find the connection string.** Open the server values file and read `migrate.database.url`. When that key isn't set, read `database.url`. The string names the two values used below, `<database>` and `<role>`. Omit any password, because the load command asks for it at a prompt. If the string has a certificate path, point it at a copy on the machine where you are working.

2. **Create the second database.** Log in to the `postgres` database as a database administrator and run:

   ```sql
   CREATE DATABASE <database>_restored OWNER <role>;
   ```

3. **Repeat your access settings at once.** Any PostgreSQL role can connect to a new database and read its live session text. If the current database restricts `CONNECT` or has default privileges, apply the same settings to `<database>_restored` right away.

4. **Decrypt and load.** Change the database in the connection string to `<database>_restored`, replace the backup and key names with their paths, and use a `pg_restore` whose major version matches your database server:

   ```bash
   age -d -i cma-backup.agekey cma_server-<old-version>.dump.age \
     | PGSSLMODE=require pg_restore -d '<connection-string-for-restored-database>' --no-owner --exit-on-error
   ```

When an error appears, correct its cause and remove the partial database:

```sql
DROP DATABASE <database>_restored;
```

Then create the database again, with its access settings, and rerun the load.